**Covering everything under a directory in a Claude Code sandbox write rule**

To allow or block sandboxed writes to everything under `src` on Linux or WSL2, name the directory as `./src`, or give every path its own entry. The pattern `./src/*` doesn't do this job. On those platforms its asterisk is read as a literal name, so it reaches only something in `src` called `*`, and it reaches nothing otherwise. A `/**` at the end is the sole wildcard honored in Claude Code's `sandbox.filesystem.allowWrite`, `denyWrite`, and write `ask` entries there.

```json
{
  "sandbox": {
    "filesystem": {
      "allowWrite": ["./src"]
    }
  }
}
```